`allowed_domains` and `blocked_domains` are settings on a tool's entry in the agent toolset in Claude Managed Agents (beta). Set either one to further restrict the `web_search` and `web_fetch` tools. They are configured on the tool, separately from the environment's networking. Environments with `unrestricted` networking and self-hosted environments place no limit of their own on these two tools.